An operations lead at a furniture workshop is reviewing add-ons before his staff use them. For one that connects Claude to Zoom's drawing boards, he wants to know how many actions it can take and what kinds.

Zoom Whiteboard for Claude lists 16 tools, the named actions the plugin offers, and their names fall into four groups. Five create whiteboards: `create_a_whiteboard` and four more that begin with the same words. Four find, update or delete whiteboards, such as `list_whiteboards` and `delete_a_whiteboard`. Four manage a whiteboard's collaborators, including `add_collaborators_for_a_whiteboard`. Three work with whiteboard content, each beginning `whiteboard_content_`. For his review, the notable point is that the set goes beyond reading: it includes tools that delete whiteboards, collaborators and content.